If a meeting-creation system needs backpressure control, that is, a way to hold work back so that it does not all reach Zoom at once, then every operation that touches Zoom should go through a queue. Incoming webhooks follow a fixed order as well: the signature is checked first, and only afterward does the durable write happen. These are the third and fourth core rules of the High-Volume Meeting Platform use case in the Zoom plugin, a partner-built plugin for Claude.